Code execution, used as the way to handle data files, is one of the Claude Platform levers for trimming input and context tokens. Anthropic tried it on a data task of 25 questions and recorded a 92% saving. Accuracy went up too: all 25 answers were correct, against 7 otherwise. The run also finished faster. One condition applies to the saving, which was measured with prompt caching turned off.